**Porting an older agent to Claude Haiku 5.5. It swaps long search results for one-line summaries between tasks. Keep that?**

Drop it. Anthropic tested this kind of prune, which replaced each search result of over 2,000 characters with a one-line extract at each task boundary, but on an earlier model without preserved thinking. Claude Haiku 5.5, Claude Sonnet 5.5, Claude Opus 5.5 and Claude Fable 5.2 all have preserved thinking. On those models, when your application edits an earlier turn such as a tool result, the thinking blocks that already follow it become invalid, and the Claude API request can then get a 400 error. Use server-side compaction to shrink the history instead.